**New to this. What kinds of things do people actually ask Claude once Chatbase is connected?**

The Chatbase plugin listing in the Claude marketplace gives four example requests:

- "Find the questions my agent couldn't answer this week and turn the top ones into Q&A."
- "Rank today's leads as hot, warm or cold."
- "Our return window is now 45 days, not 30: update my agent."
- "Write this week's support report for leadership."

The first fills gaps in the support agent's knowledge, the second sorts the leads your agents collected, the third updates the agent after a policy change, and the last produces a weekly report. All of them are written in plain language and run against your Chatbase workspace.